`make ops-image` is a target in the openshell-policy quickstart of Anthropic's claude-quickstarts repository. It builds the ops container, which holds the OpenShell CLI, the prover, `ant` and agentpolicy beside a Dockerized NVIDIA OpenShell gateway. The build uses hash-locked packages. Two variables affect where those packages come from: `PIP_CONF` names a package mirror, and `PUBLIC_INDEX=1` allows PyPI.

```sh
make ops-image                 # hash-locked packages; PIP_CONF names a mirror, PUBLIC_INDEX=1 allows PyPI
```